What will the market look like when the drug under study is likely to launch? Could multi-target approaches shift the competitive calculus? Which novel modalities or approaches are coming? Anthropic's asset-comps skill, from the anthropics/life-sciences repository, has Claude answer each question in its own short paragraph, labelled temporal projection, combination threats and emerging threats respectively. The three paragraphs appear together in the competitive map under the heading Competitive Dynamics.